**How to approve an app for Linked billing: a walkthrough for customers**

Linked billing, a beta feature of Claude Platform OAuth, lets your Claude organization pay for the usage of an app that you approve. Before you begin, confirm that you hold the Admin or Billing role in the organization you plan to link, because approval requires one of those two roles.

The approval page shows up to four screens. Each one carries the app's name and a **Cancel** button.

1. **Select an organization.** Pick the Claude organization to link. You won't see this step if you belong to a single Claude Platform organization. An organization with nothing but a Claude subscription isn't counted. If you belong to several, the step can appear even when just one is able to link, and then the ones that can't link are listed too.
2. **How it works.** Read the explanation that your organization pays for this usage at its own rates, then click **Continue**.
3. **Set a monthly spend limit.** This amount is the app's spend cap, the most it can bill you each month. The field is blank at first. Type a whole number of US dollars, or click **Continue without a limit** and confirm that choice.
4. **The final review.** Check what the app is allowed to do, cap included, and click **Link and authorize**.

Your browser then returns straight to the app. Anthropic shows no confirmation screen in between, so landing back in the app is the expected result.